# Brief for an interface designer: what a Claude status line will say

Someone who watches an agent run many tool calls in a row needs evidence that work is happening. On the Claude Messages API, progress updates supply it. They are in beta: engineers set `thinking.display` to `"updates"` and send the `thinking-display-updates-2026-08-18` beta with every request. The same feature fits a product whose notes between tool calls stopped appearing as text after a model switch.

**Who the text is for.** An update is addressed to the person watching. It is a brief report of a finding and a next step, and it is not Claude's reasoning, so a label such as "Reasoning" would misdescribe it. One status line per step is the intended presentation.

**A sample.** A user asks why logins fail after an hour. Claude reads `auth.py` with a `read_file` tool, and the result shows that tokens last 3,600 seconds. The update that follows says that tokens in auth.py last an hour and that Claude is checking whether session.py refreshes them. A `read_file` call on session.py comes next.

**How to encourage updates.** The system prompt can ask for a note at every step:

```python
system="Before each tool call, say what you found and what comes next.",
```

**What the layout must tolerate.** That instruction is not a guarantee. On supported models such as `claude-sonnet-5-6` and `claude-opus-5-5`, Claude can make a tool call with no update in front of it, or it can write a short remark as an ordinary text block. Design a state for a step that has no status text, and a place for text that arrives between calls.